Andy Fang said on "Office Hours with Boris Cherny" that teams at DoorDash do not necessarily need everybody to be a domain expert, and that people should be encouraged to be as fluid across the codebase as possible. The DoorDash co-founder pointed to mobile engineers, many of whom the company now encourages to try being more full stack. He said that shift was a lot more accessible at the time of the interview than it had been even a year earlier.